Wei trains new developers at a manufacturing company. Her slides show a suggested follow-up task in Claude Desktop with a choice to hand the work off remotely, but trainees say the choice is missing from their screens.

The company uses a third-party deployment of Claude Desktop, and the missing choice is "Send to cloud". Version v2.31226.0 (2026-10-08) removed that option from the Code tab's suggested-task cards in third-party deployments. The reason was that third-party deployments cannot use it, so earlier versions displayed an option that was unusable there.

The trainees' installations are working as intended. What was removed was the option, not the suggested-task cards. Wei should retake her screenshots on v2.31226.0 or later and drop the "Send to cloud" step from the lesson for staff on the third-party deployment.